**`record_finding`: session-local notes**

`record_finding` is a custom tool in the Claude Cookbook context engineering example (March 20, 2026). It takes freeform text and appends it to a Python list that belongs to the current session:

```python
if name == "record_finding":
    finding = tool_input.get("finding", "")
    notes.append(finding)
    return f"Finding #{len(notes)} recorded (session-local)."
```

Its description says so explicitly: "Findings are held for the duration of this session only; they are not persisted across sessions." Carrying information from one session to the next is left to the Claude API memory tool, `memory_20250818`.